Searching across every page of a documentation set, reading and editing its content directly, and shipping the changes are tasks that Claude can carry out through a connector in the Claude marketplace. These abilities run from finding content through to shipping an edit. The marketplace listing that describes them belongs to the Mintlify connector, which connects Mintlify to Claude.